**Decision guide: does interleaved thinking affect my Claude agent?**

Interleaved thinking means that Claude can reason after a tool returns and before it acts again. Four questions show whether you need to think about it.

*Does the agent's next step depend on what a tool returns?* If so, the feature matters to you. Claude can weigh each result and adapt its plan, for example by treating a stock question differently once a lookup shows sales rising.

*Are you sizing output limits or estimating cost?* For a task with many tool calls, take interleaved thinking into account, because Claude can think after each result and not only at the start of the turn.

*Has reasoning shown up in the middle of your tool loop?* That is interleaved thinking at work, and it is expected. If your aim is a status line for users between calls, with no reasoning on screen, use progress updates for that display.

*Which product are you building on?* The starting point differs:

| Product | State of interleaved thinking |
| --- | --- |
| Messages API | On by default, as part of adaptive thinking |
| Managed Agents | Always on, because Managed Agents sets adaptive thinking itself |

One need does not belong on this list: running several tools in sequence. Claude chains tool calls either way, so interleaving is a matter of where reasoning occurs in the turn. Two models, Claude Opus 4.5 and Claude Haiku 4.5, are a special case and interleave only with the deprecated extended thinking and the beta.